Daniel runs desktop services at an engineering company. He is deploying Claude in Office and wants fine control over which parts of the add-in are switched on and which are switched off.

The Claude for Microsoft 365 Install plugin has a command for this:

```
/access-policies
```

It builds the `access_policies` value. The plugin's listing in the Claude marketplace describes that value as "the granular, IAM-shaped way to allow or deny add-in features", meaning it is shaped like identity and access management rules and works at a fine level of detail. Daniel runs `/access-policies` to build the value that states which features of the Claude Office add-in are allowed and which are denied. The same plugin also provisions the add-in's direct cloud access and generates its customized manifest.